Most SDK code that creates agents, starts sessions or manages memory stores on Claude Platform contains no beta header at all, even though these requests require one. The reason is that the Anthropic SDK fills in the headers for Claude Managed Agents, which is in beta, whenever a call goes through a Managed Agents or memory store namespace. Session-scoped file listing, meaning `files.list` with a `scope_id` filter, is the exception, and it needs `betas: ["managed-agents-2026-04-01"]` written out explicitly.